A Claude user who needs a business contact's verified email, direct dial number and company details can ask for them in conversation through the Lusha plugin. Lusha's entry in the Claude marketplace sums up its purpose as "Find and enrich B2B contacts and companies," and it says each result also comes with buying signals that carry dates. Funding rounds and job changes are two examples of the buying signals that Lusha reports.